**Letting Claude work without watching every step**

*Question:* Honestly, I sit and babysit Claude the whole time it's working on something long, and I'd love to walk away for a while. Does anyone teach how to do that without worrying about what I'll come back to?

*Answer:* Claude Academy does. Its "Build with Claude" collection includes material on running long, hands-off sessions that you can trust, which is the problem you describe: extended work where you aren't steering each step. The collection covers Claude Code, the Claude API, and agents, and it is on academy.claude.com. It also teaches splitting a big task across subagents that work in parallel.